**Do I have to cap spending one person at a time?**

*Our design department has forty people on Claude Enterprise, and entering a monthly cap for each of them sounds tedious. Is there a bulk option? Also, one designer already has her own cap. What happens to it?*

Use a group spend limit. On Enterprise plans you can assign a per-user monthly spend limit to a group, and it applies to every member of that group. Put the forty designers in one group and set the amount once. The figure is per user, so it applies to each member.

The designer with her own cap stays on it. Group limits work alongside individual limits, and an individual spend limit takes precedence over any group limit.